**Our document library shows one drawing revision and the ERP shows another. Will the supplier escape skill pick one and build the RFQ anyway?**

It will not. The `supplier-escape-to-alternate-source` skill in Claude for Manufacturing treats a disagreement between the library's drawing revision and the ERP as a hard stop at step 4, the step where `supplier-quote-request` builds the request for quotation (RFQ) package for an alternate source. That package is meant to carry the drawing and specification at the verified current revision. The skill gives its reason directly: "Sending the wrong revision is the classic expensive error this exists to prevent."